Kwame manages devices for a nonprofit. He has set up a line of text meant to appear above the Claude message box, but staff see nothing, and searching `main.log` in a laptop's logs directory for `sessionStatusLine` returns no match at all.

For the status line in Claude Desktop on third-party (3P), which shows the first line printed by an installed program, an empty search has two explanations. The program may have printed nothing, which isn't logged. A budget script that stays silent when its data file is unreadable is one example. The other possibility is that the `sessionStatusLine` key hasn't reached the app.

Kwame restarts Claude Desktop and checks which configuration source applies on that laptop, since the key belongs in the same configuration source as his other keys.